**The point at which a cheaper bill may mean weaker results**

Working down the ordered list of Claude API cost levers, a developer eventually runs out of savings that leave quality intact. Every lever past that point buys lower cost with some of the model's capability. Stacking several such changes would hide which one hurt results, so they go in singly, each scored against the project's eval. The first levers on that side of the line are effort and budgets.